**Spotting connector calls in Cowork and Claude Code transcripts**

Connector (MCP server) activity can be identified by tool name in Cowork and Claude Code sessions run on users' machines, because each connector tool is called under a name of its own. That approach doesn't carry over to Claude Science, whose connector calls sit in code passed to the `repl` tool. For Cowork and Claude Code, a Claude Enterprise client reading the Compliance API local session transcript looks for `tool_use` blocks whose `name` follows the pattern `mcp__<server>__<tool>`.